**Q: Until now we've only had a Claude Console organization, and we're adding Claude Enterprise next quarter. Do I have to find a different API for token and cost numbers on the Enterprise side?**

No. The Usage and Cost Analytics API reports token usage and cost for either kind of organization: Claude Console, which is for building with the Claude API, and Claude Enterprise, which is for using Claude apps such as claude.ai. A program that needs those figures should call it in both cases.

The keys do differ by organization type. Console Admin API keys manage a whole Claude Console organization, and only admins create them. A Claude Enterprise organization has the Enterprise Admin API key, which manages the organization through the APIs its scopes cover.